**We want to take the Claude for Manufacturing floor view into our morning meeting. What does the caption under it have to say?**

Four things, according to the plugin's artifact style guide. The caption under the floor schematic names the density mode and the active OEE cutoffs, and it carries two fixed notices: "State as of the last export, [timestamp]. Not live." and "Positions are approximate." The guide's example looks like this:

```html
<figcaption>Full view · good at or above 75%, poor below 60% (defaults, not confirmed for this plant) · State as of the last export, Aug 31, 2026 23:00. Not live. Positions are approximate.</figcaption>
```

In that example the density mode is "Full view", and the 75% and 60% cutoffs are labelled as defaults not confirmed for the plant.